A product manager who does not write code wonders what place people like her will have as agents take on more software work. JetBrains CTO Vladislav Tankov sketched his company's direction for Anthropic in August 2026. JetBrains expects the models built by LLM providers to keep getting more capable, so what matters now, he said, is a kind of "cockpit" for software development: a space where agents and people collaborate and people manage the process. JetBrains sees an opportunity to build the next generation of products across the agentic software development lifecycle to power it. Tankov forecast that developers will ship more and better code with agents, non-technical roles will have a larger part in creating software, and organisations will get governance and clarity on return on investment.